Only 0.4 points separated the two scores of the cheapest setting in Anthropic's DeepResearch Bench II runs: 57.2% over the 44 fully graded research tasks and 56.8% over all 50, with refused or stopped attempts scored 0. The matching costs per task were $1.13 USD and $1.11 USD. This setting produced answers to all four biology tasks in each run, and one attempt on a different task was halted by a safety check that Anthropic applies to its own evaluations. The setting was Claude Sonnet 5.5 at `high` effort.